Before a weekend rollout, an infrastructure engineer named Yusuf edits the settings file for his company's gateway for Claude Code. He wants to find mistakes in it without bringing the service up.

Claude Code 2.1.334 added a command that checks a gateway config file without starting the gateway, with his own path in place of `<file>`:

```
claude gateway --config <file> --check config
```

The release also added two signals for when Yusuf does start it. A start now reports a bad managed policy before the gateway connects to Postgres. The Claude apps gateway also warns at startup when a managed MCP server holds a `${...}` placeholder that Claude Code would send as written. If that warning appears, Yusuf looks through his managed MCP servers for the placeholder.